**Worked example: two intersecting circles**

The solver heuristics file (solver_heuristics.md) of the math-olympiad plugin, kept in Anthropic's claude-plugins-official repository, holds that induction, invariants and extremal arguments often do not fit olympiad geometry. It offers six other tools: coordinate bash, auxiliary points, power of a point, spiral similarity or rotation, inversion and angle chasing. The example below applies two of them.

*Setup.* Coordinate bash means placing the figure in coordinates and computing explicitly, a method the file calls "Ugly but reliable." Coordinates are chosen to kill degrees of freedom, with the origin at a center and an axis along a line. For two circles with centers M and N and radii r and R, set M=(0,0) and N=(d,0). The intersection points then have x-coordinate (r²+d²−R²)/2d.

*Numbers.* Take r=13, R=15 and d=14. The formula gives (169+196−225)/28 = 5. On the circle centered at M, y² = 169−25 = 144, so the circles meet at (5,12) and (5,−12).

*Power of a point.* This rule says that for a point P and a circle, the product PA·PB is the same for every line through P meeting the circle at A and B, which turns ratios into equalities. Let P=(5,0) and use the circle centered at M. The vertical line through P meets it at (5,12) and (5,−12), so the product is 12·12 = 144. The horizontal line meets it at (−13,0) and (13,0), so the product is 18·8 = 144, the same value.

*With more circles.* When a figure has many circles or tangencies, the file recommends inversion about a well-chosen center. Circles through that center become lines, and tangencies become simpler tangencies.